**Q: Where does Anthropic keep example code for the Claude Agent SDK? I want something I can actually run, not fragments.**

There are two places to look, depending on what you want. Complete, runnable Agent SDK applications are in the `claude-agent-sdk-demos` repository on GitHub, at github.com/anthropics/claude-agent-sdk-demos. Those are whole projects you clone. Guided recipes are in the Claude Cookbook, and the Agent SDK recipes there are written in Python. If you learn best by reading a finished application and adapting it, go to `claude-agent-sdk-demos`. If you would rather follow a guided Python walkthrough, open the Claude Cookbook instead.